Before approving a new plugin for her team, Grace, who leads analytics at a meal delivery company, wants a complete list of the kinds of outside tools it can be linked to.

The plugin is the Data Analyst plugin in Anthropic's knowledge-work-plugins GitHub repository, and it has four connector categories. Each one has its own placeholder, a name starting with two tildes that the plugin's files use to stand for whichever tool the user connects:

| Category | Placeholder |
|---|---|
| Data warehouse | `~~data warehouse` |
| Notebook | `~~notebook` |
| Product analytics | `~~product analytics` |
| Project tracker | `~~project tracker` |

The workflows are written against these categories rather than specific products, so Grace can go down the four rows and note which of her team's tools fits each one.